An oversized file that a file check covers is refused by default in Inference hooks (Claude Enterprise, file checks in beta), unless shadow mode is on or the file falls outside the rollout percentage. That is the **Block (default)** choice of **Files over the limit**. Its alternative, **Allow with no check**, sends no file frame and passes the file, which opens a bypass to any member who inflates a file past the limit. The threshold is **Largest file size (MB)**: a whole number, 1 to 30, default 30, never higher, counted at 1,048,576 bytes per MB.